**Just got into Claude Duet! Which apps should I hook up first, and where do I control what it can get into?**

Begin with your email and calendar. After those, add the apps where your work actually lives, such as Google Drive, HubSpot, QuickBooks or Docusign. Claude Duet (research preview) can do more for you once it knows your work, so put your effort into connecting the tools it doesn't have yet.

Some of this may already be done. Claude Duet runs on your Claude account and can use any apps you previously connected in Claude. Access is managed in your Claude settings, and if you want to restrict what it can do in a particular app, you can turn off that connector's tools in your connector settings.